**Four misconceptions about Message Batches in the Claude Java SDK**

The statements in bold below are wrong. Each concerns the Message Batches API, which processes sets of Claude Messages API requests asynchronously.

**"A beta is switched on request by request."** It is declared once for the batch. `.addBeta(...)` belongs on the outer `BatchCreateParams` builder, the one that collects requests through `.addRequest(...)`. It does not go on the `Request.Params` of a single request, where `.model()` and `.maxTokens()` are set.

**"The 300,000-token beta works with any Claude model."** Calling `.addBeta("output-300k-2026-03-24")` lifts the `max_tokens` cap to 300,000 for batches on supported models only. Claude Opus 5.6 is excluded, and so is Claude Sonnet 5.6.

**"Every class on the beta path starts with `Beta`."** Only the result classes do, such as `BetaMessageBatch` and `BetaMessageBatchIndividualResponse`. The params classes `BatchCreateParams` and `BatchResultsParams` are spelled exactly as on the non-beta path, and their beta versions are found in `com.anthropic.models.beta.messages.batches`. Code that calls `client.beta().messages().batches()` therefore mixes prefixed result types with unprefixed params types.

**"The batch returned by `cancel` reports that it has ended."** The call accepts the batch's ID and returns a `MessageBatch` whose processing status prints as `canceling`:

```java
MessageBatch canceled = client.messages().batches().cancel(batch.id());
System.out.println(canceled.processingStatus()); // canceling
```

The status `MessageBatch.ProcessingStatus.ENDED` is a different value, the one that a polling loop waits for before reading results.